A patent-landscape search startup shelved its evaluation of Claude Fable 5 in June 2026 when the team could no longer reach the model. The ticket has sat in a "blocked" column since then, and a product manager asks whether it can move.

It can be reopened. On July 1, 2026, Anthropic restored access to Claude Fable 5 and Claude Mythos 5, and published a statement with more information at https://www.anthropic.com/news/redeploying-fable-5.

The two models were aimed at different audiences when they launched on June 9, 2026. Claude Fable 5 (`claude-fable-5`) was open to all customers, while Claude Mythos 5 (`claude-mythos-5`) was for Project Glasswing participants. The startup is an ordinary customer, so the engineer points the evaluation suite back at `claude-fable-5` on the Claude API and reruns the patent queries that were left unfinished.